Ravi wrote a whole chat feature for his yoga studio's Zoom assistant in one evening. It does not work, and he cannot say whether the incoming notifications or the outgoing messages are at fault.

The last step of the recipe in the Zoom plugin's Windows Meeting SDK guide (anthropics/knowledge-work-plugins) is to test incrementally, in this order:

1. Start with event logging only.
2. Verify that events fire correctly.
3. Add action methods one at a time.

Events are the callbacks that the Zoom Windows Meeting SDK makes on a registered listener, and action methods are controller calls that change state. For Ravi, this means first letting `onChatMsgNotification` do nothing but print a line and confirming that the line appears when a message arrives. Only after that does he add a single action such as `SendChatTo` and test again.